**My Claude API telemetry destination has a `traces.endpoint_url` set. Does that matter if I change the port in `endpoint_url`?**

Yes. On a telemetry destination (an organization's OpenTelemetry export target) that has a `traces.endpoint_url`, any update that changes the hostname or port of `endpoint_url` must set `traces.endpoint_url` as well. You have two choices: a URL with the new hostname and port, or `null`. This body for `POST /v1/organizations/telemetry_destinations/{destination_id}` takes the second option:

```json
{
  "endpoint_url": "https://collector.example.com:8443",
  "traces": { "endpoint_url": null }
}
```

A hostname or port change also removes all registered headers, so add the new endpoint's `headers` to the same request if it needs any.